Gabe Maggiotti, Director of Machine Learning Engineering at ASAPP, said in Anthropic's case study of the company: "We have experienced that Anthropic has better alignment." The study calls Claude's alignment capabilities a crucial differentiator for ASAPP's customer service work. It says that where other AI models might ignore instructions or make problematic assumptions, Claude adheres to defined parameters. No particular Claude model version is named for this claim.